**Reordered keys and a relocated cache marker**

Between two turns with Claude Fable 5.2, a client library re-indents the request body, sorts the keys in each object, and shifts the caching marker to a later message. The thinking blocks in the history remain valid. The Claude API parses the JSON before comparing the content that precedes each block with what was recorded, so layout and ordering of keys vanish. The marker only says where to cache, and Claude doesn't read it. For these reasons the prefix check skips JSON formatting, key order, and `cache_control`.